**Schema-less tool: the Claude text editor**

"Schema-less" describes how the Claude API's text editor tool is defined. Other tools come with an input schema written by the developer, but this one needs none. Its schema is built into Claude's model and can't be modified. For Claude 4 and later models, a definition with a type and a name is enough, as in this argument to `client.messages.create` in the Python SDK:

```python
tools=[{"type": "text_editor_20250728", "name": "str_replace_based_edit_tool"}]
```